`/maker-setup`, the Cardputer onboarding command in the cwc-makers plugin of anthropics/claude-plugins-official, has a rule for machines where `git` is not available: "don't install it." Claude is told to download the GitHub tarball, an archive of the moremas/build-with-claude repository, instead. The reason the command gives is that `curl` and `tar` ship with macOS, Linux and Windows 10+ out of the box.